Picture a support bot on the Claude API that sends instructions in its system prompt, defines three tools, and passes a history containing a screenshot, a PDF manual and two tool results. Claude then thinks at length and writes an answer. Each of those items draws on one shared token space: the instructions, the tool definitions, everything in `messages`, the extended thinking and the final text. That shared space is the model's context window, and generated output is not exempt from it.